**Q: Which test, sample or generated folder names make Code Review skip a REVIEW.md?**

Code Review in Claude Code skips a `REVIEW.md` that sits in or below a subdirectory with any of these names:

* **Tests**: `test`, `tests`, `__tests__`, `testdata`, `fixtures`, `__fixtures__`, `golden`, `corpus`, `snapshots`, `__snapshots__`
* **Examples**: `example`, `examples`, `sample`, `samples`, `demo`, `demos`
* **Generated code**: `generated`

A name must match the whole subdirectory name. The match applies at any depth and ignores case, so `Tests` counts and `integration-tests` doesn't. Third-party names such as `vendor` and `node_modules` are skipped under the same rule. To keep review checks for code in these folders, write them in the root `REVIEW.md` or in a parent subdirectory's `REVIEW.md` that Code Review reads.